`client.models.list()` in the Anthropic Python SDK queries the Claude Models API and returns a page object. That object auto-paginates, meaning that looping over it moves through the pages of results without extra code. The correct way to visit every model is to iterate the page object directly. Its `.data` attribute should not be used for this job.

```python
for m in client.models.list():
    print(m.id, m.display_name)
```